# User Profiles in the Claude API and How to Change Them

A platform built on the Claude API often serves many separate parties, and a user profile is the API's record of one of them. The `UserProfile` object stands for an entity that the platform serves through the API. That entity can be an end-user of the platform's product, or it can be a company that the platform resells Claude access to.

Each profile has a string ID of the form `uprof_...`, for example `uprof_011CZkZCu8hGbp5mYRQgUmz9`. One use of the ID is attribution. A Messages, Message Batches or token counting request can carry it in the `anthropic-user-profile-id` header, which attributes the request to that entity:

```
anthropic-user-profile-id: uprof_011CZkZCu8hGbp5mYRQgUmz9
```

The same ID selects a profile for editing. The Update User Profile endpoint takes it as the `user_profile_id` path parameter:

```
POST /v1/user_profiles/{user_profile_id}
```

An update is partial. The fields in the request body are changed, and every field left out of the body keeps its stored value, so a caller doesn't have to resend the whole profile to alter one detail.

Four body parameters are available, and each is optional: `access_type`, `external_user_details`, `metadata` and `name`. The endpoint also lists two optional headers, `anthropic-version` and `anthropic-workspace-id`. A reseller whose customer has changed its company name, for instance, can send a body that contains `name` alone, and the access type, external details and metadata on that profile stay as they were.